**Is there a cheat sheet for which `kind` goes with which `pattern`?**

For preserved-thinking prefix breaks on the Claude API (cases where content before a replayed `thinking` block changed), `pattern` names the cause and `kind` groups causes by what changed:

- `system_changed`: `system_rerendered`
- `tools_changed`: `tool_set_changed` and `tool_schema_changed`
- `multiple`: `system_and_tools_changed`
- `blocks_removed`: `rolling_truncation` and `tail_kept`
- `blocks_replaced`: `compaction_summary`
- `blocks_modified` or `blocks_removed`: `first_message_rewritten`

Several patterns share one kind, so `tools_changed` alone won't tell you whether a tool was added or only its description was edited. Likewise, `blocks_removed` can mean a sliding window, keep-tail compaction or a stripped opening message. Read the attribution line from the `prefix_diff.py` script to separate them.